With `fallbacks` set, several Claude API features follow a refused request to the next model. In the server-side fallback beta, server tools, the MCP connector and the advisor tool carry over, and the fallback model can call them. Compaction and context editing carry over as well, although a declined summary doesn't fall back. The tool runner works without streaming, but a stream can fail after a fallback.